**When the "How do you want to sign in?" dialog box is absent**

The **How do you want to sign in?** dialog box is how Claude offers **Continue with Claude** for an MCP connector with the beta Claude sign-in option. Claude doesn't show it in every case; examples include the Claude mobile apps and, on the Enterprise plan, anywhere other than the connector's test page. Whenever it isn't shown, people connect through the developer's login page as usual.